**Q: I assumed that passing `allowedTools` in code wipes out whatever permission rules are in the settings files. Is that right for the TypeScript Agent SDK?**

No, it doesn't replace them. In the Claude Agent SDK for TypeScript, permission rules that you pass in `allowedTools` or `settings` add to the rules in the loaded settings files: local (`.claude/settings.local.json`), project (`.claude/settings.json`) and user (`~/.claude/settings.json`). The rules from those files stay in effect alongside yours.

Single values behave differently. For most of them, Claude Code takes the value in `settings` over the value in those files. If your goal is to keep the user, project and local files from loading at all, pass `settingSources: []` in the `query()` options.